**Q: Search plus page retrieval in a single Messages API call, Python SDK. Possible? What goes in the request?**

Yes. Put the web search tool and the web fetch tool (which retrieves full webpage and PDF content) side by side in the `tools` array:

```python
client = anthropic.Anthropic()

response = client.messages.create(
    model="claude-opus-5-6",
    max_tokens=4096,
    messages=[
        {
            "role": "user",
            "content": "Find recent articles about battery recycling and analyze the most relevant one in detail",
        }
    ],
    tools=[
        {"type": "web_search_20250305", "name": "web_search", "max_uses": 3},
        {
            "type": "web_fetch_20250910",
            "name": "web_fetch",
            "max_uses": 5,
            "citations": {"enabled": True},
        },
    ],
)
print(response)
```

Each tool carries its own settings. Here `max_uses` is 3 for search and 5 for fetch, and `citations` is switched on for the fetch tool. The type `web_fetch_20250910` is the basic fetch version, without dynamic filtering of the retrieved content.